A release manager called Jun has two jobs to hand off to the cloud. One is a cleanup that should happen a single time. The other should repeat on a timetable that he wants to write out himself.

Both fit options that Claude Code 2.1.334 added to Claude Code on the web. The New scheduled task dialog has a frequency menu, and that release put two more choices in it: One-time and Custom. With them, a cloud Claude Code task can run once or on a cron schedule, which is a recurring timetable written as a cron expression.

Jun opens the New scheduled task dialog for the cleanup and selects One-time from the frequency menu. For the repeating job he creates a second task, selects Custom, and gives it a cron schedule.